**`ActionTemplate` and `handler` in an action file**

`agent/custom_scripts/actions/add-expense.ts` is an example TypeScript action in the UI state and components design of the claude-agent-sdk-demos email agent. It exports `config`, an `ActionTemplate` with `id`, `name`, `description`, `icon` and a `parameterSchema` listing `properties` and `required`. It also exports an async `handler(params, context: ActionContext)` returning `Promise<ActionResult>`.

```typescript
export const config: ActionTemplate = {
  id: "add_expense",
  name: "Add Expense",
  description: "Add an expense to the financial dashboard",
  icon: "💰",
  parameterSchema: {
    type: "object",
    properties: {
      amount: { type: "number", description: "Amount in dollars" },
      category: { type: "string", description: "Expense category" },
      description: { type: "string", description: "Description" },
      date: { type: "string", description: "Date (ISO format)" },
      emailId: { type: "string", description: "Source email ID" }
    },
    required: ["amount", "category", "description", "date"]
  }
};
```